The records of a museum audio-guide builder look wrong after an unlink. The first call failed with `503`, the second succeeded, yet its response named fewer connections than the museum had. Nothing was missed. From the Claude Platform OAuth revocation endpoint (a Beta Service that can change), `503` means that the request didn't finish and that whatever it already ended stays ended.

Retry with backoff, using the same parameters and a new client assertion, the short-lived JWT that the app's identity provider signs. The retry finishes the rest and returns HTTP 200:

```json
{
  "revoked_connection_ids": ["ocon_01HV9Z"]
}
```

This list leaves out the connections that the earlier request ended, so it isn't a full record of the unlink. A retry by `user_profile_id` should happen within a day.